# Pairing session: do we need our own HTTP wrapper for Claude?

Two engineers discussed a branch in which the newer one had begun to write a wrapper around the Anthropic Go SDK.

**Ines:** What does the wrapper do that the SDK doesn't?

**Tomasz:** Three things. It adds a body field that `MessageNewParams` lacks, it runs our code around requests, and it creates trace spans.

**Ines:** Start with the field. The SDK has a request option for undocumented body fields, `option.WithJSONSet`. You give it a path in sjson syntax and a value. Assume `params` is your `anthropic.MessageNewParams`:

```go
message, err := client.Messages.New(ctx, params,
	option.WithJSONSet("some.json.path", map[string]string{"my": "object"}),
)
```

**Tomasz:** So the typed struct stays, and the option adds the extra field to the request body. What about running our code around requests?

**Ines:** Request middleware goes in through `option.WithMiddleware`. If what you want is a different `http.Client` altogether, there is a separate option that replaces the default:

```go
client := anthropic.NewClient(
	option.WithHTTPClient(&http.Client{}),
)
```

**Tomasz:** I planned to open a span by hand for every call. Should that become middleware?

**Ines:** Check first whether our application registers an OpenTelemetry tracer provider. When one is registered, the SDK itself emits a span for each request it sends, and we can forward those spans to our observability platform.

**Tomasz:** The tracer provider is registered at startup, so spans are covered. I'll replace the wrapper with `option.WithJSONSet` for the field and `option.WithMiddleware` for our request code.